**Task budgets: set once to preserve prompt caching**

Task budgets (Claude Messages API beta, header `task-budgets-2026-03-13`) work best with prompt caching when the budget is set on the initial request and left unmodified by the client. Claude then self-regulates against a countdown that the server maintains. The marker showing that countdown is injected server-side on each request, so it does not match across requests. One exception applies when client code compacts or rewrites the history: pass `remaining` on every request, and update it only when history is replaced again.